`type: enabled` paired with `budget_tokens` is the `thinking` setting for manual extended thinking, and Claude 4.7 and later models do not support it. The Claude API returns a 400 error for such a request. Adaptive thinking, where Claude determines when and how much to think, replaces it. On Claude Opus 4.8 (`claude-opus-4-8`), for example, the first value returns the error and the second is the supported one:

```json
{"type": "enabled", "budget_tokens": 10000}
```

```json
{"type": "adaptive"}
```